**The MCP Events extension in `mcpdo`**

The Events extension, identified as `io.modelcontextprotocol/events`, is defined only for the 2026-07-28 MCP protocol and later. To use the `events/*` commands of `mcpdo`, the experimental MCP Inspector connection client, connect with `--era modern` or use a catalog entry that sets `protocolEra: "modern"`.

```bash
mcpdo connect my-server --era modern
mcpdo @my-server events/list
```

If the connection is legacy, or the server doesn't advertise the extension, every `events/*` command fails with `events_unsupported` and sends nothing.